Controlling releases, experiments, and AI behavior in production without leaving the editor is the stated goal of a Claude plugin that pairs a server connection with two groups of skills. The connection goes to mcp.launchdarkly.com, the MCP server that LaunchDarkly hosts. The skills are for CodeControl, which handles feature flags in code, and AgentControl, which handles agent configs. Both come with the LaunchDarkly plugin.